**Why an unversioned floor layout may show no machine figures**

Machine figures appear on the `daily-production-report` floor view only for rows whose status is `confirmed`. A saved layout whose rows carry no `Status` column therefore draws no figures, since such rows default to `proposed` until someone confirms them again; rows without a `Read` column default to `clear`. These defaults belong to the version 1 reading, which applies whenever the `Layout version` or `Contract version` line is missing. The floor layout contract of the claude-for-manufacturing plugin, itself at contract version 2, lays down this fallback.